**Any limits when filtering the chat list with `user_ids[]`?**

*I tried adding `order_by=updated_at` to a per-user query and it failed.*

That failure is expected: user-filtered queries on the Compliance API chat list (Claude Enterprise only) always sort by `created_at`, and `order_by=updated_at` returns a 400 error. Each request takes 1–10 `user_ids[]` values, which you obtain from List organization users. A legal hold on named custodians is a typical use.

In return, this form supports `after_id`, `before_id` and `project_ids[]`.

```bash
curl --fail-with-body -sS -G \
  "https://api.anthropic.com/v1/compliance/apps/chats" \
  -H "x-api-key: $ANTHROPIC_COMPLIANCE_ACCESS_KEY" \
  -H "anthropic-version: 2026-10-21" \
  --data-urlencode "user_ids[]=user_01WxYzAbCdEfGhJkMnPqRsTu" \
  --data-urlencode "created_at.gte=2025-06-01T00:00:00Z" \
  --data-urlencode "limit=100"
```